**Q: What are the package names for Anthropic's SDKs? Need Python and TypeScript.**

Anthropic's Python SDK is the package `anthropic`, installed with pip:

```bash
pip install anthropic
```

The TypeScript SDK from Anthropic is `@anthropic-ai/sdk`, used with Node and npm:

```bash
npm install @anthropic-ai/sdk
```

If you plan to follow the Claude Academy course Claude Platform 101, expect both. Most of its demos use the Python SDK, while three lessons use the TypeScript SDK: "Your first API call", "What is tool use?" and "Building with Claude Code". You don't need to be an expert in either language.